# Who acts on which MCP tunnel error: an escalation table

Three parties resolve MCP tunnel problems in Claude Enterprise: the operator who runs the tunnel stack on Helm or Docker Compose, an Owner (Owner or Primary Owner) who opens **Organization settings > Tunnels** in claude.ai, and the Anthropic account team. For research preview tunnels, the table holds from release 3.0.0.

| Message | Operator | Owner | Account team |
| --- | --- | --- | --- |
| Helm: `chart reference digest mismatch` | Compare the command's chart version and digest with your records or the MCP tunnel releases list | None | When both values are correct |
| Setup: `maximum of 2 non-archived certificates` | Run setup again, or add the cluster or host again if the failed install was removed, then test with a tool call | First, revoke an unused certificate with the operator | None |
| Client: `HTTP 403 Forbidden` | On a forward proxy, allow WebSocket upgrades and include the tunnel's organization in any Tenant Restrictions list | Add a missing egress address to the IP allowlist | None |
| Client: `exceeds limit 100` | Remove routes or move some to another tunnel | None | Ask about the route limit |

Three warnings go with the table. The digest in Helm's error can belong to a replaced chart, so don't adopt it. A new token doesn't cure a 403. Revoking a CA fails requests immediately on installs that still use it, until an Owner adds it again or you replace it.

The client message `invalid credential` depends on its cause. Correct a tunnel ID that differs from the tunnel's page. Create a new tunnel if this one is archived, which is permanent. A research preview tunnel for chart 2 or earlier, marked "This is a beta tunnel", needs the upgrade from research preview. Contact the account team when your plan or compliance configuration rules out tunnels.